The Unreal Reference Map in the Zoom plugin of Anthropic's knowledge-work-plugins repository has a list headed "Drift Signals to Watch" for Zoom's Meeting SDK wrapper for Unreal. It contains two items. The first is wrapper version lag relative to the latest native platform SDK versions. The second is Blueprint node names or signatures that change from one Unreal wrapper release to another.